**Creating and maintaining credentials in a Claude API beta vault**

Placing a credential in a vault through the Claude API beta requires the vault's ID and a `POST` to `/v1/vaults/{vault_id}/credentials`. The same path with `GET` lists that vault's credentials. For one credential, the address is `/v1/vaults/{vault_id}/credentials/{credential_id}`, where `GET` reads, `POST` updates and `DELETE` deletes. Appending `/archive` to that address and sending `POST` archives it. These are the operations Create a Credential, List Credentials, Retrieve a Credential, Update a Credential, Delete a Credential and Archive a Credential.